**The Opus 5.6 system card document**

Anthropic's system card for Claude Opus 5.6 is published at https://www.anthropic.com/document/claude-opus-5-6-sonnet-5-6-system-card. It records two kinds of information about the model: the safety evaluations carried out on it and the deployment decisions made for it. Claude Opus 5.6, whose Claude API model ID is `claude-opus-5-6`, was released on December 21, 2026 for long-running agentic coding and knowledge work. The system card is hosted on anthropic.com and is a separate document from the model's launch post.